**I corrected the setting: is anything left to do on my self-hosted server?**

One step remains. Suppose you changed `mail.port` from `465` to `587`, or switched `console.url` to an `https` address, on a self-hosted Claude Managed Agents server. Each of these fixes, like any other fix for a settings error, is followed by restarting the server, in the way you do when you set up email. On Docker Compose, run `docker compose up` only in a terminal with no `ANTHROPIC_`, `CMA_`, `SSL_CERT_`, or proxy variables set.